**Q: One of my rows in Claude Code's agent view needs real back-and-forth. How do I get into the full conversation, and how do I get back out to the list afterward?**

Going in is called attaching. In agent view (opened with `claude agents`), select the row and press `Enter` or `→`. The background session takes over your terminal as a full interactive Claude Code session, with the whole conversation available.

Coming back out is called detaching. Press `←` on an empty prompt, and you return to the table of sessions. A background session keeps running without a terminal attached, so you can leave it and attach again later. Agent view is in research preview, and these keys may change.